**Q: We're moving an app from one Claude model to another and plan to copy the thinking settings over unchanged. Safe?**

Check before you copy. On the Claude API, thinking is configured through the `thinking` field, and what a particular value of that field does is decided per model. A value that produced one behavior on your old model isn't guaranteed to produce the same behavior on the new one. Thinking also has display defaults and a set of limits that apply whenever it is in use, so include both in the migration review. The thinking configuration reference in the Claude Platform docs covers the `thinking` field, each model's handling of each value, the display defaults, and the limits.